Six sections, always in the same sequence, make up a meeting-ready estate and tax brief for a household. The Executive Summary leads, followed by Since We Last Met and then Document status. The Prior-year tax look-back comes fourth and the Comparison table fifth, and Flags, sorted by priority, close the file. This layout is prescribed by the estate-and-tax-brief skill that Anthropic publishes in its Claude for Financial Advisors plugin.